Ninety days from the filing of the complaint is the typical range given for serving process in federal court under FRCP 4(m), with the note that the court may extend it. For a federal civil appeal, the notice is listed at about 30 days after judgment is entered (FRAP 4(a)(1)(A)), becoming 60 days when the United States is a party. These ranges are in the federal table of `legal-clinic/references/plausibility-bands/IL.md`, within the Claude for Law School Clinics plugin in Anthropic's claude-for-legal repository.